Military and Veteran Family Assistant is a connector for Claude that was built in partnership with Blue Star Families, whose website is https://bluestarfam.org/. The connector is listed in the Claude marketplace, and it gives Claude a reviewed list of programs so that military and veteran families can find and access resources.